**Skills turned off in Claude, yet still working in Claude Code**

A member may find Claude Code using skills and plugins from their own computer although the organization has skills switched off, and in some organizations plugins can keep working as well. This is expected, because the organization-level value governs using skills in Claude and syncing skills and plugins from Claude into Claude Code. The Claude Compliance API reports that value through `GET /v1/compliance/organizations/{organization_id}/settings` under the name `skills_enabled`.